**Q: I want our ten most-invoked plugins. Do I need to set the sort direction explicitly?**

No. On the Claude API's Get Plugin Usage endpoint, `order` defaults to `desc` when `order_by` names a metric, which gives a top-N ranking:

```
GET /v1/organizations/analytics/plugins?date=2026-03-02&order_by=invocation_count&limit=10
```

`order` accepts `asc` or `desc` and applies to `order_by`, or to the default sort field, `plugin_name`, when `order_by` is omitted. For that default sort column the direction defaults to `asc`. Add `order=asc` to a metric sort to see the lowest values first. Sending `order` without `order_by` returns 400 if the request also has `group_by[]` or a filter on `product`, `rbac_group_id` or `user_id`.